**No signal handlers ship with `EnvironmentWorker`**

`EnvironmentWorker` registers nothing for SIGTERM or SIGINT. In a self-hosted Claude Managed Agents deployment, the application hosting this SDK worker has to translate both signals into cancellation. TypeScript code aborts the `signal` given to the worker, Go code cancels the context, and Python code cancels the task that runs `run()` or `handle_item()`:

```python
task = asyncio.create_task(EnvironmentWorker(client, workdir="/workspace").handle_item())
loop = asyncio.get_running_loop()
for signum in (signal.SIGINT, signal.SIGTERM):
    loop.add_signal_handler(signum, task.cancel)
with contextlib.suppress(asyncio.CancelledError):
    await task
```